A consistent Voice of Customer page across product areas depends on each product manager clustering feedback by the same method, with a common severity scale, the same standing sources and one brief format. In Claude Cowork, a team achieves this by building those choices into a skill and sharing it among teammates. The skill used for this is a customized version of `/synthesize-research` from the Product Management plugin.